`{"type": "unrestricted"}` is the `networking` value on a Claude Managed Agents `environment_variable` vault credential for cases where you can't enumerate the domains in advance. Whenever the domains are known, the strongly recommended form is `limited` with an `allowed_hosts` list of the outbound hosts the secret can be substituted for. Limiting the credential this way prevents the key from ever being sent to unauthorized hosts.

```json
"networking": { "type": "limited", "allowed_hosts": ["api.notion.com"] }
```